**Q: What order do I follow to move our Enterprise Frontier Safeguards data storage to a new Cloud Storage bucket? We serve Claude to our customers from Google Cloud.**

For a platform running Enterprise Frontier Safeguards (EFS, in beta) on Claude Models on Google Cloud (Google managed), replacing a bucket takes four steps:

1. Respond to the current bucket's open Safety Cases, which appear when automated review finds possible misuse, and wait until they close.
2. Add a second module block and output to your Terraform `main.tf` under new names, then run the Terraform commands again.
3. Set up notifications for the new bucket.
4. Sign in as an admin and save the new bucket.

Keep the old bucket working until it expires, since Anthropic still needs it for data already stored.